**We're decommissioning an inference worker, and Claude's Admin API won't let me archive its service account. What's blocking it?**

If the response is HTTP `400`, look for a live federation rule that still references the account. In Workload Identity Federation (WIF), a rule binds an issuer (your registered OIDC provider) to a service account, and neither one can be archived while a live rule references it. Archive the rule first, then the account and the issuer. With the Python SDK and an `org:admin` OAuth token:

```python
client = anthropic.Anthropic()

client.organization.federation.rules.archive("fdrl_01ABCDEFabcdef0123456789XY")
client.organization.service_accounts.archive("svac_01ABCDEFabcdef0123456789XY")
client.organization.federation.issuers.archive("fdis_01ABCDEFabcdef0123456789XY")
```

When other live rules use the same issuer or account, they block the archive call too, so each of them has to be archived beforehand.